**`BetaIterationsUsage`**

`BetaIterationsUsage` is the per-iteration token usage breakdown that the Claude beta Messages API reports in `usage.iterations`. It is an array in which each entry represents one sampling iteration, with its own input and output token counts and cache statistics. Entries are discriminated by `type` and come in four kinds, one of which, `BetaAdvisorMessageIterationUsage`, covers an advisor sub-inference iteration.

```
BetaIterationsUsage = array of
    BetaMessageIterationUsage
    or BetaCompactionIterationUsage
    or BetaAdvisorMessageIterationUsage
    or BetaFallbackMessageIterationUsage
```